Per-message `output_config.effort` is the beta way to switch Claude Sonnet 5.5 to another effort level mid-conversation while keeping the prompt cache. Editing the top-level `effort` value between requests invalidates that cache. Once made, a per-message change applies to every later turn until another change replaces it. The feature requires adaptive thinking. If the request uses the setting below, which turns off up-front thinking, a per-message value that differs from the level in effect returns a 400 error.

```json
{"thinking": {"type": "between_tools"}}
```